**I keep seeing "memory store" and "memory" in Claude Managed Agents. Are those two names for the same thing?**

They are two levels of one feature. A memory store is the container: it is scoped to your workspace and persists across sessions. A memory is one text document inside a store, and each memory is limited to 100KB. The URLs show the nesting:

```
/v1/memory_stores/{memory_store_id}                        the store
/v1/memory_stores/{memory_store_id}/memories/{memory_id}   one memory
```

A store for a support agent could hold one memory for product notes and another for escalation rules, with the 100KB cap applying to each document separately. These endpoints are in beta and use the header `anthropic-beta: agent-memory-2026-07-22`, which the SDK sets for `client.beta.memory_stores.*` calls.